**What should my ticket to the cloud team say when I request a bucket for agent files?**

*They provision storage, and I run self-hosted Claude Managed Agents on Kubernetes.*

For the Files API preview, ask for a private bucket that holds nothing else and carries no rules that delete, archive or lock objects. On AWS, it must be created in the same account as your server's identity. Then request this access for the server's workload identity:

- **Amazon S3:** permission to get, put, delete and list objects, plus permission to abort multipart uploads
- **Google Cloud Storage:** the Storage Object User role
- **Azure Blob Storage:** the Storage Blob Data Contributor role

State too that only this deployment gets access to the bucket.